**Why a new capability shows up as a prompt change**

An agent gains one capability mid-conversation, and a diff of consecutive Claude API requests shows a change in `system`, not in `tools`. On Claude Mythos 5.1 and other models with preserved thinking, which check replayed reasoning against the original system prompt, that is a break. Freezing the prompt and appending a message for each addition or removal, along the lines of "You can now call X", avoids it. The cause is an architecture in which callable tools are enumerated in prompt text behind a single generic dispatcher tool.